At a health insurer, a compliance analyst keeps her own spreadsheet of which Claude features staff may use with member health records. She built it from meeting notes and forwarded emails, and two rows now contradict each other.

The document she should rely on is the Implementation Guide for HIPAA Entities on the Anthropic Trust Center. For the HIPAA-ready Claude Enterprise offering (Enterprise plans only), it is authoritative on every feature's status: covered by the Business Associate Agreement (BAA), available but not covered, or disabled. It also holds the detailed implementation requirements and technical specifications.

She can get it in two ways. On the Trust Center, she must request access to view it; requests from domains matching existing customer accounts are approved automatically. The guide can also be downloaded directly during the HIPAA setup flow, which the organization's Primary Owner runs.